A sports news site generates one-line captions for match photos, and its engineers expect to swap models often. They tried pointing their Claude Sonnet 5.5 code at Claude Sonnet 5.6, and it broke on the line that told the model to skip reasoning.

That line set `thinking.type` to `"between_tools"`, which is how Claude Sonnet 5.5 turns off up-front thinking on the Messages API. Claude Sonnet 5.6 always thinks, and code that turns thinking off fails on any model of that kind.

Low effort is the portable way to get quick, cheap captions. It works on models that allow thinking off and on models that always think, so the same approach survives a model change. For a move to Claude Sonnet 5.6 from a thinking-off setup, remove the off switch and start at `low` effort.